**Q: Our positions drift over time. Does the Commercial Counsel plugin keep up, or is it stuck with whatever I told it on day one?**

It keeps up. The README for the Commercial Counsel plugin in Anthropic's claude-for-legal repository says the practice profile, the `CLAUDE.md` document describing your team, isn't static and improves as you use the plugin. Two mechanisms come from the plugin's side: skills tell you when an output relied on a default you should tune, and the `playbook-monitor` agent proposes updates when your practice diverges from your playbook. You also have three ways to change the profile yourself. You can re-run setup, edit the `CLAUDE.md` file directly, or tell a skill to record a new position.